# Design Note: Initializing Again After a Dropped Connection

An application built on the TypeScript Agent SDK can lose its transport while Claude Code is waiting on a permission decision. This note covers what a repeated `initialize` request recovers and what it changes.

**Unresolved permissions come back.** The control-response wrapper for a successful `initialize` carries an array called `pending_permission_requests`. It sits on the wrapper, outside the `SDKControlInitializeResponse` payload. It lists the permission requests that this Claude Code process has issued and not yet resolved, each as a complete message shaped like the ones the session streams while running: `{ type: "control_request", request_id, request }`.

**The SDK does the redelivery.** Application code doesn't parse the array. The SDK reads it and passes each entry to the `canUseTool` callback, the same redelivery that `reinitialize()` triggers after a transport gap. An entry may repeat a request the callback saw before the connection dropped, so the callback has to handle repeated request IDs idempotently.

**Empty and absent mean different things.** From Claude Code v2.1.268, a successful `initialize` response always includes the array, and it is empty when the process has nothing unresolved. Earlier versions could omit it. A client that parses the wire protocol on its own should read a missing field as a sign of an older CLI, not as proof that no request is pending.

**Hooks depend on the route.** With Agent SDK v0.3.238 or later, the payload's `hooks_applied` field shows the outcome when the request carried hooks. It is `true` for a session's first initialize, and also for a repeat sent over the CLI's stdin, where the new hooks replace the earlier ones. A repeat sent to a remote session yields `false`: the hooks are ignored, which keeps a second client from overriding the first client's hooks.